**Q: Extra comments can't hurt a pull request, can they? I was going to put a thorough explanation on each private helper in anthropic-sdk-php.**

They can hurt it. REVIEW.md, the review instructions for the Anthropic SDK for PHP, tells reviewers to report two kinds of comment as Important, alongside functional bugs. The first is a comment that restates the code. The second is a comment that runs past three lines on a symbol that is not public.

Private helpers are not public, so a four-line explanation on one of them would be flagged, while three lines stays within the limit. The length limit is stated only for non-public symbols. The rule against restating the code carries no such condition.